Pointing a new Claude Managed Agents (beta) session at an agent and an environment created earlier takes only their IDs. In Rust, those two IDs go in before `.build()`, while extras like a budget or async tools are chained on after it. The type that follows this two-stage pattern is `SessionCreateParams`.

```rust
let base = SessionCreateParams::builder()
    .agent(&agent_id)
    .environment_id(&environment_id)
    .build();
let params = base.async_tools(BetaManagedAgentsSessionAsyncToolsParams::enabled());
```